# Worked example: matching Jeff Rubin's three signs to their evidence

Jeff Rubin, Senior Vice President and Chief Digital Officer at Syracuse University, named three signs that the university's Claude rollout was working: "When a professor redesigns an exam and scores jump 12 points, when a budget officer finishes in minutes what used to take hours, when a dean pulls a donor report that used to take two weeks; that's when you know it's working." Each sign corresponds to an episode in Anthropic's case study of the university.

**Sign 1: the exam.** Rubin's own course is the matching case. He replaced a multiple-choice practice exam with a flash-card format in which students typed answers and Claude graded them. Exam scores rose 12 points.

**Sign 2: the budget officer.** This evidence is a reported conversation. A budget planning officer told Ryan Elstad of the Data and AI team that tasks once measured in hours took minutes with Claude. Asked by Elstad whether he had gone home early, the officer answered, "No, I got more work done."

**Sign 3: the donor report.** The related project lets deans obtain donor reports filtered by geography and giving history in minutes. The case study described it as soon to be released, after about three months of data preparation.

**What the signs support.** For Rubin, preparing students to work with AI matters as much as any single product the university builds on it. He predicted that "AI is going to be a life skill" and said, "AI isn't just a tool we hand our community, it's a skill we teach them to use well."